`error_code()` is the method to call on the API error in the Anthropic Rust SDK when the Admin API refuses a customer-owned storage request (Enterprise Frontier Safeguards, beta, Google Cloud Storage setup). Rust needs it because its error text doesn't hold the response body. The Python, TypeScript, C#, Go, Java, PHP and Ruby SDKs work differently: the call fails with an error whose text contains the full body, and you look there for `error.details.error_code`.